Two engineers on an agent platform team disagree. Their app lets people configure a server on their own machine with a single click, and Darnell thinks the safety prompt is optional polish that could appear once setup finishes. Anika thinks it is obligatory and belongs up front.

Anika's reading matches SEP-1024, the Model Context Protocol (MCP) proposal created on 2025-07-22. Its security controls are written with MUST, not offered as suggestions. They apply to MCP clients that support one-click local MCP server configuration, which describes this team's app. Their timing is also fixed: the controls come into play before the client executes any command to install or configure a local MCP server, so a prompt shown afterward would not satisfy them. Because SEP-1024 is preserved as a historical record, the team should confirm the wording in the current MCP specification.